After moving a Zoom Team Chat bot to a new server, an operations engineer at a logistics firm finds that real requests from Zoom arrive but are all turned away with "Invalid signature". The requests are webhooks, the HTTP POSTs that Zoom sends when users interact with the bot.

The Team Chat webhook guide in the Zoom plugin for Claude gives the cause as a wrong secret token. The server calculates an expected signature from the secret token to verify the `x-zm-signature` header of each webhook. The guide reads the token from an environment variable and advises against hardcoding it:

```javascript
const SECRET_TOKEN = process.env.ZOOM_VERIFICATION_TOKEN;
```

The fix is to verify that `ZOOM_VERIFICATION_TOKEN` matches the value in Zoom Marketplace. The engineer compares the variable on the new server with the Marketplace value and corrects it if the two differ.